**Q: I heard Marketo is the marketing automation platform that comes set up with Anthropic's marketing plugin. Do I have that right?**

That's mistaken: the included server is HubSpot. In the marketing plugin from the GitHub repository anthropics/knowledge-work-plugins, the Marketing automation category includes a HubSpot MCP server, while Marketo appears among the other options, together with Pardot and Mailchimp. Marketo can still serve in that role. The plugin files use the placeholder `~~marketing automation` for whatever tool the user connects in this category, and the plugin's `CONNECTORS.md` says the placeholder might mean HubSpot, Marketo, or any other marketing platform with an MCP server.